**Is there a Claude plugin for those "comment a word and I'll DM you" campaigns?**

Yes. Chatamatic is a plugin listed on the Claude marketplace at claude.com/marketplace/plugins/chatamatic. According to its listing, it lets you set up comment-to-DM campaigns from your AI on five platforms: Instagram, Facebook, Threads, LinkedIn and WhatsApp. A comment-to-DM campaign is one in which a person comments or messages a keyword and Chatamatic responds by sending that person something of yours, such as a link. The listing page has an "Add to Claude" button for the plugin.